**`evaluated_permission == "ask"` on Managed Agents tool events**

On an `agent.tool_use` or `agent.mcp_tool_use` event in a Claude Managed Agents stream, an `evaluated_permission` of `"ask"` marks a call that is paused until the client decides. Two permission policies lead there: `always_ask`, and `auto` in cases where it made no determination. The check below uses the Python SDK's beta sessions API.

```python
with client.beta.sessions.events.stream(session_id=session.id) as stream:
    for event in stream:
        if (event.type == "agent.tool_use" or event.type == "agent.mcp_tool_use") and event.evaluated_permission == "ask":
            ...  # paused for your decision
```